A Python developer maintains a tutoring agent that calls tools to fetch practice problems over long study sessions. His project is on version 1.0 of the Claude Python SDK, and he wants the tool loop to condense old history when it gets large.

The `compaction_control` setting will not do it. In v1.0 and later, the Python SDK's tool runner does not support client-side `compaction_control`, the option through which an SDK summarizes and replaces history on its own.

What fits is server-side compaction at a token threshold, where Anthropic's servers handle the compaction. It works together with the tool runner, so the tutoring loop can stay in place. He turns it on by passing the `compact_20260112` edit in the request's `context_management` parameter.